**Revoking the old environment key**

Revocation of the old environment key is the final step of key rotation for Claude Managed Agents self-hosted sandboxes on Kubernetes, after the new key is in the `cma-environment` Secret and the dispatcher has restarted. Do it only when the sessions that started under the old key have gone idle. Sandboxes already hold session tokens that were issued under that key. Where revoking a key also ends the tokens issued under it, revoking early costs those sessions their work in progress.